**HIPAA Implementation Guide**

The HIPAA Implementation Guide is what to check, in addition to the Claude API feature eligibility tables, for what a Business Associate Agreement (BAA) covers before protected health information (PHI) goes through a feature. Eligibility for zero data retention (ZDR) is a separate question from BAA coverage. The guide marks the web fetch tool as not covered, for example, while the tables rate that tool "Yes" for ZDR and "No" for HIPAA. A ZDR arrangement will not block such a feature, so success of a request proves nothing about coverage.